Hannah is building a small status feed for a support team's agent. She started writing her own sentences for every kind of alert, assuming she would receive only cryptic codes.

She can skip that work, because each notification delivered to a `Notification` hook in the Claude Agent SDK includes a `message` field with a human-readable description. A `title` may come with it, but that field is optional, so her code must cope when it is missing. A `Notification` hook is a callback that receives the agent's system notifications. In Python:

```python
async def notification_handler(input_data, tool_use_id, context):
    title = input_data.get("title", "")
    message = input_data.get("message", "")
    print(f"{title} {message}".strip())
    return {}
```

In TypeScript, she casts the input to `NotificationHookInput` from `@anthropic-ai/claude-agent-sdk` to access the `message` field.